# How to set up Intuit QuickBooks in Claude

This guide covers installing the Intuit QuickBooks plugin in Claude, linking a QuickBooks company, and bringing in transactions.

## Before you begin

You need to be in the United States and to use Claude on web or desktop. Every Claude plan is eligible, although your QuickBooks plan determines whether some features are available. If your organization is on a Team or Enterprise plan, an Owner or Primary Owner must add both the plugin and the connector before you can proceed. When the plugin doesn't turn up in search, check your location and that owner step.

## Step 1: Install the plugin

1. Open Plugins at claude.ai/plugins.
2. Search for "QuickBooks."
3. Select "Intuit QuickBooks" and click "Add."
4. Click "Finish setup" if it appears.
5. Click "Try in chat."

## Step 2: Connect your account

The connection happens the first time you use the plugin.

1. When Claude asks you to connect QuickBooks, sign in with your Intuit account.
2. Pick the company that Claude should work with.
3. Select the permissions you want to grant.

If you have never used QuickBooks, ask Claude to help you create an account.

## Step 3: Bring in your transactions

With QuickBooks connected, ask Claude to help you connect your bank accounts and cards. Sales from outside services can come in as well; Shopify, PayPal, Stripe, and Square are examples of such services.